The rest-api skill of the partner-built Zoom plugin, in anthropics/knowledge-work-plugins, assigns separate jobs to two of its resources. The Commerce reference file, `references/commerce.md`, is for endpoint discovery and inventory in the Zoom Commerce API. The `../examples/` folder is for orchestration patterns, and the reference says not to treat it as the canonical source of path names.